When the goal is to write a better prompt for Claude, a developer has concrete methods to apply. One is to give the prompt structure with XML tags, and another is multishot prompting. Both fall under prompt engineering, the craft of prompt writing. They are ways of improving a prompt, not ways of scoring it; measuring the result is the job of prompt evaluation.